A marketing coordinator has inherited a patchy spreadsheet from a trade show. Some rows hold only a LinkedIn link, some have a name and an employer, and others have nothing but an email address. She wants to fill in the gaps without starting over.

This task is called enrichment, which means adding details to records that already exist, and the RocketReach connector for Claude handles it. It can enrich an existing list from four kinds of starting point: LinkedIn URLs, names and employers, email addresses, or NPI numbers. Her three row types match the first three, so each row already carries something RocketReach can work from. Once she has added RocketReach from the Claude marketplace, she can bring the list into the conversation and enrich it there.